**Q: I've set up a few integrations before, so I like to check first: does the Bonsai plugin for Claude have tools that delete or read data, and what are they called?**

It lists both. Bonsai, a business tool for freelancers, solopreneurs and consultants, shows six deletion tools on its Claude marketplace page, all prefixed with `destroy_`:

```
destroy_invoice
destroy_invoice_item
destroy_note
destroy_note_link
destroy_project_budget
destroy_task
```

Five read tools are listed as well, four prefixed with `get_` and one with `list_`:

```
get_company
get_doc
get_note
get_task
list_board_groups
```

These appear on the page alongside the plugin's creation tools, such as `create_invoice` and `create_task`.